A developer supporting a cross-asset desk notices that a volatility request for a crude futures contract and one for dollar-yen call different tools. He wants to confirm that this is intended.

It is. The `/analyze-option-vol` command in the LSEG Financial Analytics Plugin, from Anthropic's anthropics/financial-services repository, tells Claude to determine the asset type while gathering input so that it selects the correct vol surface tool. A vol surface shows implied volatility across strikes and expiries. The routing has two branches:

- Equities, indices and futures go to `equity_vol_surface`.
- FX goes to `fx_vol_surface`.

An underlying such as "CL@RICROOT" is a future, so it uses `equity_vol_surface` even though the tool's name mentions equity. A pair such as "USDJPY" uses `fx_vol_surface`. From either surface, the command extracts the same three measures: ATM vol at each tenor, the 25-delta risk reversal and the 25-delta butterfly.